A developer at a property management firm pulls tenant names and unit numbers out of maintenance emails. She uses structured outputs on the Claude API, which constrain Claude's reply to a JSON schema, and she calls `claude-opus-5-6`. Her home-made safety net wraps the JSON parser in a try block and guesses afterward why a record broke.

The response itself can carry the answer. Now and then, though rarely, a structured outputs response might fail to match the schema that was sent. On models later than Claude 5.5, the `stop_reason` field, which says why Claude stopped generating, can hold the value `schema_enforcement_failed` to signal that mismatch. Her code should read `stop_reason` before touching the text, and parse the JSON only when the value is `end_turn`. Under any other stop reason, the output might not fit her schema.